**Briefing: a Code w/ Claude 2026 session on decomposing an agent**

"Tool, skill, or subagent? Decomposing an agent that outgrew its prompt" is the title of a session at Code w/ Claude 2026. Its subject is a design question about agents, which the session's description on claude.com puts this way: "When does logic belong in a tool, a skill, or a subagent?" Those three are the candidate places for a piece of an agent's logic, and the session offers a decision framework for choosing among them.

The description says that participants will learn the framework "by doing." They start from an existing agent that they inherit, an inventory agent that is 402 lines long. They then decompose it, meaning that they break it into parts, and they do this work live on Claude Managed Agents.

Testing runs through the whole exercise. According to the description, participants run evals (evaluations) after every change "to see what flips." Each step in taking apart the 402-line inventory agent is therefore followed by its own round of evals before the next change is made.